# Code walkthrough: a Python guard for Linked billing requests

Linked billing (beta, Claude API) lets customers pay for a product's Claude usage through their own Claude organization. This plain Python helper, which is application code and not part of an SDK, checks the model and selects the beta header value.

```python
LINKED_BILLING_BETA = "user-profiles-billing-2026-10-01"

SUPPORTED_MODELS = {
    "claude-fable-5-2", "claude-fable-5-1", "claude-fable-5",
    "claude-mythos-5-2", "claude-mythos-5-1", "claude-mythos-5",
    "claude-mythos-preview",
    "claude-opus-5-6", "claude-opus-5-5", "claude-opus-5",
    "claude-opus-4-8", "claude-opus-4-7", "claude-opus-4-6",
    "claude-opus-4-5-20251101",
    "claude-sonnet-5-6", "claude-sonnet-5-5", "claude-sonnet-5",
    "claude-sonnet-4-6",
    "claude-haiku-5-5", "claude-haiku-4-5-20251001",
}

def beta_values(model: str, sends_billing_policy: bool) -> list[str]:
    if not sends_billing_policy:
        return []
    if model not in SUPPORTED_MODELS:
        raise ValueError(f"Linked billing does not support {model}")
    return [LINKED_BILLING_BETA]
```

The first branch encodes the header rule. Only a request that sends `billing_policy` needs `user-profiles-billing-2026-10-01`, and every other request can go without it.

The set holds all twenty supported model IDs across the Fable, Mythos, Opus, Sonnet and Haiku families. Two of them end in a date, `claude-opus-4-5-20251101` and `claude-haiku-4-5-20251001`, and the comparison needs those full strings.

Permission to bill is outside this function's reach. It comes from the `billing:attribution` scope on the product's OAuth app, which the app receives when **Bill and link to organizations** is selected under **What the app can do** at creation in the Claude Console. A correct header doesn't replace that scope.

Keeping the header and model list in one module suits the feature's status. Claude Platform OAuth is a Beta Service, prerelease software provided under the developer's agreement with Anthropic (for example, the Commercial Terms of Service) and the Service Specific Terms. Its endpoints, parameters and behavior can change while the beta lasts, and it might not suit production use.